Trying a different model or system prompt for one Claude Managed Agents run does not require editing the agent. The same holds for swapping tools, MCP servers, or skills. The replacement can be supplied at session creation, where it affects that single session and leaves the agent's own configuration intact. The request does this by passing `agent` with the following type:

```
type: "agent_with_overrides"
```